The chat panel of the Claude Code VS Code extension can be opened without the Claude icon. When that icon isn't visible at the top right of the editor or in the Activity Bar, two other entry points exist: VS Code's Status Bar and the Command Palette. The Command Palette opens with `Cmd+Shift+P` on Mac or `Ctrl+Shift+P` on Windows and Linux.